The PopHIVE plugin for Claude handles questions in four public health areas across US states and counties. The first is respiratory disease activity, covering RSV, flu, COVID and measles. The second is chronic disease prevalence, covering diabetes and obesity. The third is injury trends, covering overdose, firearm and heat illness. The fourth is childhood vaccination coverage. PopHIVE's data comes from the Yale School of Public Health.